**Gateway's IP is inside a block listed in `gatewayInternalNetworks`. Claude Code `/login` still refuses on some machines. Why?**

Listing the block is only part of it. `gatewayInternalNetworks` (Claude Code v2.1.268 or later, managed settings) names the public IPv4 blocks that your internal network uses, and `/login` accepts a cloud gateway in one of them under two further conditions:

1. The connection to the gateway is direct.
2. The address that the machine itself uses on that connection sits inside the very block that contains the gateway.

Check both on the failing machines. A machine whose address on that connection is outside the gateway's block doesn't qualify. The setting adds to the default behavior, so gateways on private addresses are still accepted.